When Claude Code works with Bedrock, the way your own command handles credentials decides which setting fits. A command that renews the expired credentials kept in `.aws` belongs under `awsAuthRefresh`. A command that hands the Bedrock credentials over as JSON belongs under `awsCredentialExport`. Neither is restricted to administrators, because Claude Code reads both from user, project, local and managed settings alike.